**Best way to keep a local copy of session tags in sync?**

Poll the Claude Compliance API's local session list (Claude Enterprise only) with the `updated_at.gte` filter, and let consecutive windows overlap. Set each run's bound a few minutes before the previous run's start time, then deduplicate sessions on `id`. The Activity Feed won't help, because it doesn't record tag changes on local sessions.

Expect a delay that depends on the user. For a local Claude Code or Cowork session, `tags` holds whatever was sent with the latest retained Claude API call. If someone edits a tag and then does nothing further in that session, the API keeps returning the earlier value until the session makes its next call.